**Troubleshooting: a Claude Managed Agents session went quiet at its budget**

**Symptom.** The agent stops working. You send `user.interrupt`, the request is accepted, and the interrupt never shows up on the event stream.

**Likely cause.** The session is paused because it reached its budget cap. Ordinarily the stream echoes the events you send: `user.message`, `user.interrupt`, `user.tool_confirmation`, `user.tool_result`, `user.custom_tool_result` and `user.define_outcome`. An interrupt sent during a budget pause is one of two exceptions. The server accepts it, ignores it and never shows it. The other missing echo belongs to a `user.tool_confirmation` whose call had already closed.

**How to confirm.**

1. Find the latest `session.status_idle` event and read its `stop_reason`. Idle alone proves little, since the session also idles when waiting for a `user.message` or when blocked on a `user.custom_tool_result` or `user.tool_confirmation`.
2. Look for `session.thread_status_idle`, which carries `stop_reason` as well. Thread status events mostly belong to multiagent sessions, so seeing one in a single-agent session may be a surprise. The primary thread emits it when pausing at a session budget.
3. Read `session.usage`. It gives a snapshot of the session's cumulative usage along with its tracked list cost.
4. Check that no `session.status_terminated` arrived. That event would mean the session ended irreversibly, through completion or through error, which is a different state from a pause.

**Related event.** A session update that changes at least one field produces `session.updated`, listing only what changed. When the change is the removal of the budget, the event carries `budget: null`.